**I asked the Compliance API for a generated file and got `Chat conversation not found`. Did I hit the wrong endpoint?**

Not necessarily, because either generated-file endpoint can return that 404 message. The wording depends on the endpoint, the form of the ID and what is missing:

| Endpoint | Possible messages |
| --- | --- |
| Generated-file metadata | `Generated file not found` |
| Generated-file content | `Generated file content not found`, `File content not found` |
| Either generated-file endpoint | `File not found`, `Chat conversation not found` |
| Either artifact endpoint | `Artifact version not found` |

All of them have type `not_found_error` and share one fix: use Get chat messages to look up the chat the ID came from, then act on that chat's state.